The data team added a new export tool to their server on Tuesday, but Kofi's agent can't find it through search until he restarts the application. His stopgap is a nightly restart.

Kofi's host uses progressive discovery, a Model Context Protocol (MCP) pattern in which the model searches a catalog of tools and loads full definitions only as needed. That catalog has gone out of date, and MCP has a notification for this case.

The mechanism applies if the server declares `listChanged: true` for tools. When it does, the host should:

1. Open a `subscriptions/listen` stream with `toolsListChanged: true`.
2. Wait for the server to send `notifications/tools/list_changed`.
3. Re-index the search catalog when that notification arrives.

With the re-index tied to the server's own signal, the export tool becomes searchable once the change is announced, and the nightly restart is no longer what refreshes the catalog.